Fix now, fix later or proceed as-is: the user picks among these after Claude merges review findings and singles out the highest-severity issues it recommends fixing. The findings come from three agents run in parallel, one checking simplicity, DRY and elegance, one checking bugs and functional correctness, and one checking project conventions and abstractions. They are the code-reviewer agents that Claude is instructed to launch in Phase 6, Quality Review, of `/feature-dev`, the Feature Development Plugin command in anthropics/claude-plugins-official on GitHub.